**How can I pull up the details of one particular work item in an environment, using the Claude platform's beta Environments API?**

Call the Get Work Item endpoint, which retrieves detailed information about a specific work item:

```
GET /v1/environments/{environment_id}/work/{work_id}
```

The path takes two identifiers. `{environment_id}` is the ID of the environment, and `{work_id}` picks out the work item under that environment's `work` path. The method is GET, and the request addresses a single item, so you need to know the `work_id` before making the call.